**Changed my @Claude config. How do I check what really took effect?**

Open a new thread and ask Claude to run the `debug-plugins` skill, then confirm from its findings what actually loaded inside the container. The `config-guide` skill in Anthropic's claude-tag-troubleshoot plugin for Claude Code recommends this check after any configuration change. The thread needs to be new because existing threads keep the configuration they were started with. `debug-plugins` ships in the same plugin and is an in-container diagnostic: it inspects mount directories, the launch command and startup logs to determine which configured plugins and skills loaded, which failed, and why.